No desktop computer and no coding knowledge: those are the two requirements that Anthropic's customer case study says were eliminated when software development moved 100% into a mobile app. The company credited with that result is Vibecode, which the case study describes as having used Claude to create the first mobile-native app builder.